**Porting a linked billing error handler between languages**

Moving Anthropic SDK error handling for linked billing (Claude Platform OAuth beta) to another language means renaming classes and accessors. For a `403`, catch `AnthropicForbiddenException` in C#, `Anthropic::Errors::PermissionDeniedError` in Ruby, or `PermissionDeniedException` in Java and PHP. For a `402`, the matching names are `AnthropicPaymentRequiredException`, `Anthropic::Errors::PaymentRequiredError` and `PaymentRequiredException`. C# reads the code from `ErrorCode`, Java from `errorCode()` and PHP from `getErrorCode()`. Go needs a structural change: inspect `StatusCode` and call `ErrorCode()` on its single type, `*anthropic.Error`.